Half-built bookshelves and confused customers are the daily business of a furniture-assembly helper on the Claude API. To end the blank screen while Claude reasons, its developer changed the `display` field on the thinking configuration, which controls what streams during thinking. Something now shows up much earlier, and he is ready to ship.

That gain may have a price. A display setting can make the answer itself arrive later, so a customer holding two panels together might see activity sooner yet wait longer for the instruction about which bolt to use. Before calling the change a win, he compares the improvement in time until anything is visible against two other numbers: time to first text and time to finish. The quality eval runs as well, since display changes are not exempt from it.